**Every new conversation, my Claude Code review subagent forgets the corrections I gave it. Can it remember them?**

Add the `memory` field to its frontmatter. The subagent gets a persistent directory that lasts across conversations, where it can accumulate your preferences, your corrections and project decisions.

```yaml
---
name: code-reviewer
description: Reviews code for quality and best practices
memory: user
---

You are a code reviewer. As you review code, update your agent memory with
the review preferences and corrections you're given.
```

Subagent memory belongs to Claude Code's auto memory feature. If you have switched auto memory off, through the `autoMemoryEnabled` setting or `CLAUDE_CODE_DISABLE_AUTO_MEMORY`, the field does nothing. The subagent then starts without memory instructions and without memory tool access.